# How to try the single agent loop kit and install its skill

Anthropic's single agent loop kit helps move a router-and-subagents system toward one agent loop that loads skills and tools on demand. These steps run its example first and then install it in your own agent repo.

**1. Get the kit.** Clone it as shown below. If you download it as a zip instead, unzip it first.

```bash
git clone https://github.com/anthropics/single-agent-loop-kit
```

**2. Run the free check.** The example in `examples/support-desk` is a small, runnable support agent with a router and six subagents, built so that each subagent has a known right answer. Its free check needs no API key and spends nothing.

```bash
cd single-agent-loop-kit/examples/support-desk
KIT_MODEL=fake python3 evals/run_eval.py --variant smoke
```

Expect nineteen lines ending in `19 tasks ran on the offline stand-in model, 0 harness errors. The plumbing works.` This run is not scored, because the stand-in model follows keyword rules.

**3. Follow the runbook.** Scores come from the real run in `examples/support-desk/RUNBOOK.md`. Following it, you watch Claude Code audit the example, fold one subagent (turn it into a skill and tools in the main agent) and print the before and after numbers.

**4. Copy the skill into your agent repo.** From the folder that contains the clone, run:

```bash
cp -r single-agent-loop-kit/skill <your repo>/.claude/skills/single-agent-loop
```

**5. Start the skill.** Open Claude Code in your agent repo and say: `Run the single-agent-loop skill.`